# Decision guide: static headers, a helper script or the hosted identity

An entry in the `managedMcpServers` list of Claude Desktop on 3P can attach several kinds of information to its requests. The right setting depends on what the MCP server needs.

**The server needs a fixed routing or tenant value.** Use `headers`, an object mapping names to values. These static headers go only to the server's own origin. They are the wrong place for credentials.

**The server needs a credential in a header.** Use `headersHelper`, the absolute path of an executable that writes a JSON object of HTTP headers to stdout. It can be combined with `headers`: the script's output is laid over the static values, and where both define a header, the script's version is sent.

Consider how the helper setting will reach devices, because `headersHelper` and its companion `headersHelperArgs` are consent-required:

| How the value arrives | User approval |
| - | - |
| MDM profile, local configuration file or Enterprise Admin Console | Not needed |
| Bootstrap server whose address was set by machine-scoped device management | Not needed |
| Any other bootstrap server | Needed before the value applies |

The `trustBootstrapDelivery` key overrides the default for bootstrap delivery.

**The server uses OAuth and Anthropic's client identity is wanted.** Set `oauth.mode` to `hosted`, an option that requires Claude.ai sign-in. The administrator and Claude.ai each supply one piece. The administrator must provide `oauth.authorizationServer`, a JSON array of the exact issuer strings that the server's authorization server advertises, because Anthropic signs the identity only for those issuers. Claude.ai provides `oauth.clientId`, filling it with the URL of Anthropic's hosted client-metadata document, so the administrator must not set that key.